**A 400 error when caching a Claude conversation on Bedrock**

A 400 error that appears after adding a request-level `cache_control` field on Amazon Bedrock (`bedrock-runtime`) can mean that the model has no automatic caching on that platform. The conversation can still use prompt caching, but the marker that ends the cached text must be moved by hand to the latest message with each turn. The marker depends on which Bedrock API is called. Callers of Converse insert a `cachePoint` following the end of that message, while callers of InvokeModel attach `cache_control` to the end of it.